**`usage.output_tokens` and progress update notes**

`usage.output_tokens` in a Claude API response includes progress updates, the notes that supported models such as Claude Fable 5.2 write between tool calls (beta). Each note is counted at its full length, although the text returned in the `thinking` block is only a summary of it. The `thinking_tokens` count leaves these notes out, despite the block type they arrive in.